**Can someone show me Python for printing what a single subagent says in Claude Managed Agents, and stopping when it's waiting for input?**

Stream the events of the subagent's session thread, which is the thread where that one agent works in a multiagent session of Claude Managed Agents (beta). With the Python SDK, where `thread` is the subagent's thread and `session` is its session:

```python
with client.beta.sessions.threads.events.stream(
    thread.id,
    session_id=session.id,
) as stream:
    for event in stream:
        match event.type:
            case "agent.message":
                for block in event.content:
                    if block.type == "text":
                        print(block.text, end="")
            case "session.thread_status_idle":
                break
```

The agent's words arrive in `agent.message` events, whose `content` is a sequence of blocks, so the loop prints only those of type `text`. It exits on `session.thread_status_idle`, the event that means the agent is awaiting input. Events from before the connection opened aren't replayed.